The file `redirect-uri-issues.md` is a troubleshooting page in the OAuth skill of the Zoom plugin for Claude, a partner-built plugin kept in Anthropic's knowledge-work-plugins GitHub repository. Its path is `partner-built/zoom-plugin/skills/oauth/troubleshooting/redirect-uri-issues.md`, and its title is "Redirect Uri Issues." The page states that common OAuth error codes fall in the range 4700-4741. It does not describe the individual codes itself. For the complete error reference and the details of a specific error, it sends readers to `../references/oauth-errors.md`.